Two siblings share a print shop. Ana works in Claude Cowork, and Luis prefers the terminal and uses Claude Code. Both want to add Anthropic's 44 skills for running a small business, and they ask whether the steps are the same.

Anthropic's Small Business plugin installs differently in each. In Cowork, Ana installs it from claude.com/plugins. In Claude Code, Luis runs two commands in order:

```bash
claude plugin marketplace add anthropics/knowledge-work-plugins
claude plugin install small-business@knowledge-work-plugins
```

The first command adds the marketplace from the GitHub repository anthropics/knowledge-work-plugins. The second installs the plugin named small-business from that marketplace. Once it is installed, the next step is to say "get me started" to begin the setup.